# Timeline of a pull request review with progress tracking

Claude Code Action, the GitHub action published as `anthropics/claude-code-action@v1`, can report on a review while it runs. A tracking comment is a PR comment that is updated as the review moves along. The option that enables it is `track_progress: true`, which provides tracking comments like the ones in v0.x. The sequence below is the one given in the "Solutions & Use Cases" guide of the anthropics/claude-code-action repository.

**Before the review:** a pull request event starts the workflow. The guide's tracking example listens for these types:

```yaml
on:
  pull_request:
    types: [opened, synchronize, ready_for_review, reopened]
```

The action step includes the setting:

```yaml
track_progress: true # ✨ Enables tracking comments
```

With tracking on, the guide says all PR details, comments and attachments are included automatically, and the workflow's own prompt is treated as custom instructions alongside the GitHub context.

**Step 1:** Claude creates the tracking comment, which reads "Claude Code is reviewing this pull request...".

**Step 2:** As it works, Claude updates that comment with progress checkboxes. The guide describes this visual indicator as an "In progress" status with checkboxes.

**Step 3:** Claude posts detailed review feedback with inline annotations.

**Step 4:** When the work is done, Claude updates the tracking comment to "Completed".

These four steps are the guide's stated expected output. The guide also calls the feature migration-friendly, meaning it suits teams moving from v0.x who miss tracking comments.